# One window per video: the design of VideoCanvasManager

The Zoom plugin, kept in the `partner-built` folder of the GitHub repository anthropics/knowledge-work-plugins, includes a Windows example of video rendering with the Zoom Video SDK. Its central piece is a C++ class, `VideoCanvasManager`, whose constructor receives two things: a parent `HWND` (a Windows window handle) and an `IZoomVideoSDK*` pointer to the SDK. Every video it shows gets a separate child window, and the destructor calls `UnsubscribeAll()`.

Those child windows come from `CreateVideoWindow()`:

```cpp
HWND hwnd = CreateWindowExW(
    0,
    L"STATIC",  // Simple static window class
    L"",
    WS_CHILD | WS_VISIBLE | WS_BORDER,
    0, 0, 320, 240,  // Size will be set by UpdateLayout()
    m_parentWindow,
    nullptr,
    GetModuleHandle(nullptr),
    nullptr
);
```

The 320x240 size is only a starting value. `UpdateLayout()` later assigns the real dimensions.

Video reaches a window through the Canvas API, which lets the SDK render directly into it. The example obtains an `IZoomVideoSDKCanvas*` from `user->GetVideoCanvas()` and passes the window handle to `subscribeWithView`, together with `ZoomVideoSDKVideoAspect_PanAndScan` and `ZoomVideoSDKResolution_Auto`. The result is a `ZoomVideoSDKErrors` value, and the code tests it against `ZoomVideoSDKErrors_Success`.

`UpdateLayout()` treats the parent's client area, read with `GetClientRect`, as a grid of equal cells. It counts the self window, if one exists, plus the remote windows to get `totalVideos`, and stops at once if that count is zero. Otherwise the column count is the square root of `totalVideos` rounded up, and the row count is `totalVideos` divided by the columns, rounded up.